Every few months Priya, a freelance copywriter, throws out her saved list of clever prompt tricks because a new tool has arrived and she no longer trusts the old list. She is tired of starting over and wants to learn something once that keeps its value.

Claude Academy's course "AI Fluency: Framework & Foundations" is designed with that goal. It sets out to build a lasting framework for working with AI systems, one that goes beyond simple and temporary tips and tricks. The skills it develops are meant to stay relevant as AI technology evolves. The framework rests on four competencies called the 4Ds: Delegation, Description, Discernment, and Diligence. Priya can practice them with Claude or another language model, since the principles apply across different AI systems.